**Aren't "archive" and "delete" basically the same thing for a Claude Managed Agents environment? The Ruby SDK has both and I'd been treating them as interchangeable.**

They behave differently and have different conditions. Archiving makes the environment read-only, and sessions that already exist on it continue. Deleting is possible only if no sessions reference the environment.

```ruby
# Read-only from now on; existing sessions continue
client.beta.environments.archive(environment.id)

# Works only when no sessions reference the environment
client.beta.environments.delete(environment.id)
```

In practice, the choice depends on whether the environment is still in use. When sessions still point at it, `archive` is the call that applies and lets them carry on. When nothing references it anymore, such as a scratch environment that never had a session, `delete` removes it.